**I added `max_tokens` to one fallback entry and the whole call now returns a 400. How do I read the message?**

*The request was fine before that edit.*

Server-side fallback (beta, header `server-side-fallback-2026-07-01`) validates the request as it would look with each entry's settings applied. `max_tokens` is a field that an entry may set, but the combined result must still be valid for the entry's model. When it isn't, you get this `invalid_request_error`:

```text
the effective fallback request for '{entry}' is invalid with `fallbacks[].{field}` overridden: {reason}
```

`{entry}` identifies the fallback entry, `{field}` is the setting you overrode, and `{reason}` explains the problem. Change that field on the entry as the `{reason}` text says.